**`networking.allowed_hosts` in Claude Managed Agents**

`networking.allowed_hosts` appears in two places in Claude Managed Agents, and the two allowlists must agree. On the environment (the agent's sandbox), it controls what the sandbox can reach at all. On a vault credential, it controls where that credential's secret may be substituted for the placeholder the agent holds. A host missing from the environment's list never connects. A host missing from the credential's list gets the placeholder instead of the real key.